A ski resort's operations team wants vendor proposals for new snowmaking gear summarized automatically. Before approving the project, the finance manager asks the developer how much extra each attached document will add to the bill, and the developer pencils in a guessed surcharge per file.

That line can be deleted. PDF support on the Claude API is billed at standard API pricing, and Anthropic adds no PDF fee on top. A proposal costs whatever its tokens cost.

Two properties of the file set the token count: the total text extracted from the document and the number of pages. Page count matters because each page also reaches Claude as an image. A short, wordy proposal and a long, sparse one therefore use tokens in different proportions. The response's `usage` field reports the consumption, including `input_tokens`.